Ten minutes is the gap to leave between the first new object in your bucket and the first real traffic to a Claude Platform workspace on Enterprise Frontier Safeguards, which is in beta. The wait matters because, until the bucket selection takes effect, Sealed Safety Data (encrypted prompts, responses and model reasoning) might go to Anthropic-managed storage. Count from the first new object under `slab/` or `safeguards-data/slab/` in the bucket selected under **Sealed Safety Data storage**.